**Sanity connector: document tools**

The Sanity connector for Claude, which manages structured content in Sanity, includes five document tools beyond its create and patch tools. The Claude marketplace listing names them as follows:

```
get_document
query_documents
publish_documents
discard_drafts
create_version
```

Going by their names, two concern reading documents (`get_document`, `query_documents`), and three concern a document's state: publishing, discarding drafts and creating a version.